Finding the ID of the curated store comes first after a dream succeeds in Claude Managed Agents, where dreams are asynchronous memory curation jobs in research preview. Wait for the `completed` status, which is the point at which the store is fully populated. Then take the result entry whose `type` is `memory_store` and read `memory_store_id` from it. Those entries live in the dream's `outputs` array, spelled `Outputs` in C# and Go. In Python:

```python
if dream.status == "completed":
    output_store_id = next(
        output.memory_store_id for output in dream.outputs if output.type == "memory_store"
    )
```